**Settlements and reconciliation from Claude**

Querying settlements and generating settlement reconciliation reports are tasks open to a Razorpay merchant working in Claude, and five tools concern settlements. Their names are `fetch_settlement_with_id`, `fetch_all_settlements`, `fetch_instant_settlement_with_id`, `fetch_all_instant_settlements` and `fetch_settlement_recon_details`. Each is provided by the Razorpay plugin, found in the Claude marketplace on claude.com under the tagline "Turn Claude into your Razorpay Dashboard Assistant".